**Why Claude Code on Windows skips a git found on a network share**

A copy of git reachable through a relative entry, a UNC entry or a link onto a network share is passed over when Claude Code on Windows looks for a program to start itself. PATH changes made in settings, on the other hand, are picked up. Both behaviors date from November 9, 2026, when Claude Code 2.1.321 changed how it searches PATH on Windows.